**Chat message or outcome: how do I decide which event kicks off a Claude Managed Agents session?**

Check whether the job ends in one deliverable that can be checked. An artifact, a report or a PR qualifies, and for those jobs the default kickoff is `user.define_outcome`, used in place of `user.message`. You supply a description and a rubric (your written pass criteria). The harness, which runs the agent's loop, grades each iteration against that rubric while the agent revises.

A request like "Review the auth module" goes out as a `user.message`. Whichever you choose, it is the only kickoff: a session starts with one of the two events, never both. In Python, either one is sent with `client.beta.sessions.events.send`.